**Resuming paused JWKS polling for a federation issuer**

The system pauses JWKS polling for a Claude API federation issuer (an external OIDC identity provider that the organization trusts) automatically, and a caller can switch it back on. This control works in one direction: it resumes polling but cannot pause it, since a value of `true` gets the request rejected. To resume, send `false` for `jwks_polling_disabled` to the beta Update Federation Issuer endpoint, authenticating with an `org:admin` OAuth access token, shown here as `$OAUTH_TOKEN`.

```bash
curl https://api.anthropic.com/v1/organizations/federation_issuers/$FEDERATION_ISSUER_ID \
    -H 'Content-Type: application/json' \
    -H 'anthropic-version: 2026-10-21' \
    -H "Authorization: Bearer $OAUTH_TOKEN" \
    -d '{"jwks_polling_disabled": false}'
```